**Bug report: tool arguments from Claude Opus 5.6 show up all at once in the live view**

*Environment.* TypeScript, `@anthropic-ai/sdk`, Claude API, model `claude-opus-5-6`, beta tool runner (`client.beta.messages.toolRunner`, which drives a tool-using conversation) with `stream: true`.

*Observed.* Text appears progressively in our activity panel. When Claude calls the `save_note` tool, its input does not trickle in, and the `input_json_delta` events, which carry pieces of the tool's input, arrive together at the end.

*Cause.* The tool was defined without `eager_input_streaming: true`. When that flag is missing, the Claude API buffers each input parameter of the tool, so the deltas come in one burst at the end. The runner's `stream: true` is only half of the setup for streaming with tools. The other half is the flag on the tool.

*Fix.* The placement of the flag depends on the installed SDK release. From 0.136.0 onward it is an option of `betaZodTool`, the helper that defines a tool from a Zod schema:

```typescript
const saveNote = betaZodTool({
  name: "save_note",
  description: "Save a note",
  inputSchema: z.object({ body: z.string() }),
  run: async ({ body }) => `Saved ${body.length} characters`,
  eager_input_streaming: true,
});
```

A project on a release before 0.136.0 spreads the returned tool and adds the flag beside it: `{ ...betaZodTool({...}), eager_input_streaming: true }`.

*Checked and ruled out.* The consumer code already had the right shape. A streaming runner is read with two nested loops, and ours was:

```typescript
for await (const messageStream of runner) {
  for await (const event of messageStream) {
    panel.show(event); // panel is our own UI object
  }
}
```

The outer loop yields one runner iteration (one message) at a time, and the inner loop handles the stream events of that iteration. No change was needed there.